Production safety classifiers were on during Anthropic's Claude Opus 5.5 elapsed-time runs on the Claude API, and they stopped some attempts. On the DRACO research benchmark, three attempts per configuration were stopped, all on a single task. On Humanity's Last Exam (HLE), the share was 3% to 4% of each configuration's attempts. A stopped attempt counted as a score of 0, and no finding changes when they are left out.